The tl;dv connector for Claude, which gives Claude read access to meetings captured by the tl;dv AI notetaker and meeting recorder, lists five tools in the Claude marketplace:

- `get-meeting-metadata`
- `get-meeting-notes`
- `get-meeting-transcript`
- `get-user-profile`
- `search-meetings`

Four of the tool names begin with `get-`, and the remaining one begins with `search-`.